For the last 12 weeks, a Common Room contact profile can show how many website visits a person made in total and which pages they viewed; the contact-research skill calls that section Website Visits. A person's persona type, background summary and influence signals go in a separate section named Spark Profile, after Common Room's Spark research, and Claude is told to include it only if the Spark data is non-null. The skill ships in the partner-built Common Room plugin in anthropics/knowledge-work-plugins.